A database vendor runs a multi-hour agent that ports a storage engine to a new architecture. It is their hardest coding job, and a lead engineer suggests turning Claude Fable 5.2 up a notch beyond the default for every agent the company runs.

The notch above `high`, the Claude API default, is `xhigh` effort. On Claude Fable 5.2 it is intended for the hardest long-running coding and agentic work, and only where a gain has been measured. The tradeoff explains the condition: on Anthropic's internal coding evaluations, `xhigh` raised scores slightly while using many more tokens.

The storage-engine port is a reasonable candidate, so the team runs its evals at both `high` and `xhigh` and compares scores against token use. If `xhigh` shows a real improvement, that agent adopts it. The company's other agents move to `xhigh` only if they also do very hard, long-running work and show a measured gain.